A contractor extending a museum's audio-guide app has a feature that touches three parts of the codebase, and he asks whether one agent should do everything or whether the work can be split. The builder agent in Harness Loop by Thinh Le, a Claude marketplace plugin, is scoped for splitting. It owns stage 3, the write stage, and it implements one slice of a settled technical design within one area of the codebase. According to the listing, several builders run in parallel, one per area, against the same contracts. His three areas therefore get three builders, each confined to its own area and each coding to contracts that they all share. The design must already be settled, and settling exact contracts before implementation is the role of the architect agent, the stage 2 owner.